A backend engineer named Tomasz has used Claude Code, Anthropic's standalone coding agent, on several side projects. At his day job he works in IntelliJ IDEA, where an agent with Claude's name has appeared, and he wonders whether it is related to the tool he likes or only shares a label. It is related. JetBrains built Claude Agent on Anthropic's Claude Agent SDK, the software development kit that is also the underlying technology behind Claude Code. Anthropic's case study on JetBrains says millions of developers now benefit from this SDK natively inside JetBrains. For Tomasz, the agent in his IDE stands on the same foundation as the Claude Code sessions he runs at home.